# Code review: creating a per-user memory store on Claude Platform on AWS

A pull request adds a shell script that creates one memory store per end user. A memory store is a container for agent memories that gets attached to Managed Agents sessions, and its creation endpoint is in beta.

```bash
curl https://aws-external-anthropic.$AWS_REGION.api.aws/v1/memory_stores \
    -H 'Content-Type: application/json' \
    -H 'anthropic-version: 2026-10-21' \
    -H 'anthropic-beta: agent-memory-2026-07-22' \
    --aws-sigv4 "aws:amz:$AWS_REGION:aws-external-anthropic" \
    --user "$AWS_ACCESS_KEY_ID:$AWS_SECRET_ACCESS_KEY" \
    -H "x-amz-security-token: $AWS_SESSION_TOKEN" \
    -H "anthropic-workspace-id: $ANTHROPIC_AWS_WORKSPACE_ID" \
    -d '{
          "name": "preferences",
          "metadata": {
            "user": "u-1042",
            "agent_hint": "Holds the writing style this user prefers."
          }
        }'
```

**Transport: approved.** The regional host, SigV4 signing with the access key pair, the `x-amz-security-token` header and the `anthropic-workspace-id` header match the Claude Platform on AWS form of the request. The version and beta headers are present.

**`name`: approved, with a note.** Reusing `preferences` for every user is allowed, since names need not be unique in a workspace. If the name is later built from user input, keep it between 1 and 255 characters and strip control characters.

**`agent_hint`: change requested.** The agent never sees `metadata`. Move this sentence to `description`, which goes into the agent's system prompt once the store is attached and allows up to 1,024 characters. As written, the response would return `description` as an empty string.

**`user`: approved, with a caution.** Recording the owning end user is a fitting use of `metadata`. Lists can't be filtered by it, though, so the script should save each returned `id` alongside the user.

**Limits to respect as the script grows.** A store takes no more than 16 metadata pairs. Each key must be 1 to 64 characters, and each string value is capped at 512.